**Writing and planning style in Claude Opus 5.6**

Claude Opus 5.6 writes more concisely than Claude Opus 5.5, and in rare cases it's too terse for detailed work such as legal review. For that kind of work, the prompt should ask for full detail. In agentic coding, Claude Opus 5.6 might begin calling tools before saying what it plans to do; when users need the plan first, the prompt should ask for progress updates. Apply either prompt in new conversations to avoid editing earlier turns.